Priya spent an hour with Claude writing instructions for turning raw bench notes into a protocol. She tried them in that same conversation, and the protocol looked excellent. The trouble is that she can't tell whether the instructions did the work or Claude drew on everything she had said during that hour. Her instructions are a skill, meaning written instructions that Claude opens when a job matches, and a fair test isolates them. Priya should start a new chat so that Claude has only the skill to go on. If memory is on, she turns it off for that chat only, and she does so before sending her first message. The Help Center shows how to change that setting. Then she runs the skill in the new chat.